**Q: A customer has many Claude Managed Agents but wants only their ticket triage agent on our MCP server. Does trusting their issuer already limit it to that one?**

No. If you check only the issuer of a workload authorization grant (beta, available by request), every agent in the customer's organization can get access. Your authorization server needs to apply the customer's policy to the calling agent, and that policy can narrow access by the `workspace` or `agent_id` claim. For a single agent, compare `agent_id`, a value such as `agent_011CYm1BLqPXpQRk5khsSXrs`.

Identify an agent by the combination of `iss` and `sub`. The grant might also carry `"nickname": "Ticket triage"`, but don't use `nickname` for authorization.